Tired of permission errors, a cloud administrator at a small logistics firm considers giving Editor to the service account behind Claude's Google Cloud calls. That account is the identity of Claude Code's self-hosted Agent Proxy, and sessions' calls run as it.

Owner and Editor are both off limits, as is any role that grants roles or creates service account keys. The identity also must not hold Service Account User or Service Account Token Creator on itself, on the orchestrator's service account, or on their project, folder, or organization.

One grant stays in place. If the proxy's credential file uses federation or impersonation that needs Token Creator, the administrator keeps that grant. Sessions must not be allowed to use the federated principal or source credentials that hold it.